An office coordinator named Beatriz sees a message from Claude appear in `#announcements` about a server migration. She has a question about the timing and needs to know which colleague was behind the post.

The answer sits under the message. Claude Tag, Claude working inside a team's Slack channels, adds an attribution line to every message it posts outside the conversation where it was asked. The line names where the message came from.

When the request came from a thread, the line links back to that thread and names whoever last addressed Claude there, as in "Sent by Claude in #team-eng on behalf of @jordan". When the request came from a DM, it names the person who approved the post, as in "Sent by Claude, approved by @jordan". Beatriz reads the line and knows whom to ask.